**How to Check the Store Connection and Edit Products with Store Manager for Horoshop by MakeBox**

Store Manager for Horoshop by MakeBox is offered in the Claude marketplace as a plugin for managing a Horoshop (Хорошоп) online store from chat. These steps cover confirming the connection and then editing the catalog, based on what the plugin's listing says its parts do.

1. **Know the connector.** The plugin includes a connector named Makebox Horoshop, and the address it connects to is ua.makebox.ai.

2. **Confirm the setup.** Use the connect-horoshop skill, which verifies two things: that Store Manager for Horoshop by MakeBox is active, and that the store is connected.

3. **Resolve connection problems.** The same skill explains how to add a store connection and how to replace an existing one. If a connector error appears, connect-horoshop explains its meaning.

4. **Find what needs editing.** The manage-catalog skill locates Horoshop products and categories and edits them.

5. **Describe the change.** With manage-catalog you can create products. You can also change a product's name, price, old price or discount, set availability or stock per warehouse, and update images, stickers and SEO (search engine optimization).

6. **Approve the change.** The listing tells sellers, "You approve every change," and that condition applies to the plugin as a whole, including catalog edits like these.